A script that has a role's tagged ID, such as `rbac_role_01SGBg3kEnZrdsVR2QmyJbvD`, and wants readable text for it can ask the Claude API. The role's name comes back in the string field `name`, its description in the string field `description`, and the tagged identifier itself in the string field `id`. These fields are part of the object returned by Get Compliance Role, called with `GET /v1/compliance/organizations/{org_uuid}/roles/{role_id}`.